**`ant` treats my "@handle" as a filename**

*YAML body on stdin to the Anthropic `ant` CLI. One value really starts with `@`. How do I send it literally?*

Escape it as `\@`. In a stdin body or a structured flag value, `ant` reads any string with a leading `@` as a file reference and swaps in that file's contents. A backslash in front stops the file load. Write the value unquoted or in single quotes:

```sh
ant beta:agents create <<'YAML'
name: '\@helper'
model: claude-opus-5-6
YAML
```

The name is sent as `@helper`. In a JSON body, the escape is written `\\@`. Do this for any body that can hold text you don't control, since otherwise `ant` sends the local file that the text names.